**Clearing thinking, Agent Skills and Claude Sonnet 4.5 in anthropic-sdk-java**

Clearing thinking as part of context management was not in the first round of context management support for Java. It arrived on 2025-10-29 alongside Agent Skills support, in version 2.10.0 of Anthropic's Java SDK. The earlier round, which included the Claude Sonnet 4.5 model and a client sleeper option, had shipped on 2025-09-29 as 2.8.0.